**`client` and `session_id`: the inputs for a self-hosted skills download**

`client` and `session_id` are both required before `EnvironmentWorker` or `AgentToolContext` can fetch an agent's skills for a self-hosted Claude Managed Agents (beta) session. Given the pair, these SDK helpers place the skills in `{workdir}/skills/` inside the sandbox that you run. A `cloud` environment, where Anthropic runs the container, involves no such step for the developer, since its skills download is automatic.